A host application built on the TypeScript Agent SDK can ask a session what it offers. For a model list with display info, call `supportedModels()` on the `Query` object; for subagents as `AgentInfo[]`, call `supportedAgents()`. The state of connected MCP servers comes back as `McpServerStatus[]` from `mcpServerStatus()`, and account details come from `accountInfo()`. Commands are listed by `supportedCommands()`, which tracks changes made mid-session as of Agent SDK v0.3.216. Commands, models, account info and output style configuration arrive together from `initializationResult()`.

```typescript
// q is the Query object returned by query()
const models = await q.supportedModels();
const agents = await q.supportedAgents();
const servers = await q.mcpServerStatus();
```